**Q: Which subagent stays as it is in the single-agent-loop-kit support-desk example, and why?**

That is `claims`, the only one of the six subagents with the verdict `keep` in the example's answer key in anthropics/single-agent-loop-kit. Three pieces of evidence were planted for it. First, it is run by an outside party, the insurer, and not by Tamberwick Home, the made-up company in the example; you can see this in `app/subagents.py` and `app/prompts/claims.md`. Second, the claim record has to be the customer's own conversation with the claims subagent. Third, it talks to the customer over several turns. The key's suggested worklist accordingly ends with "leave claims."